**`content` in a `tool_result` need not be JSON**

`content` is the field of a Claude API `tool_result` block that carries what the application sends back for a tool call, and JSON is not required there. When fine-grained tool streaming has produced input that cannot be parsed, a JSON object with one key is still a good thing to put in it:

```json
{
  "INVALID_JSON": "<the unparseable input you received>"
}
```

This wrapper leaves Claude no doubt that the application received invalid JSON, and it preserves the original input for debugging. A strict tool call whose block stays open is not reported this way.